**Q: I'm new to the Zoom plugin for Claude. Does it have anything that lists the endpoints for Zoom's email product?**

Yes. The Zoom plugin, a partner-built Claude plugin in Anthropic's knowledge-work-plugins GitHub repository, keeps that list in its rest-api skill, in the reference file `references/mail.md`. The full path in the repository is `partner-built/zoom-plugin/skills/rest-api/references/mail.md`.

The file is an endpoint inventory for the Zoom Mail API: tables that give the HTTP method, path, summary and operation ID of each operation, grouped by tag. It describes itself as the "authoritative endpoint inventory for Mail" and says it mirrors the official Zoom API Hub OpenAPI document for that product area.